A Claude Platform agent that runs for a long time might have too many tool schemas loaded, a recurring bill for the schemas it keeps, and a history filling with outdated tool outputs. Each issue has its own answer, and the answers can be layered. Outdated outputs are trimmed over the course of the conversation by context editing. The cost of the remaining definitions is spread across requests by prompt caching. The number of definitions loaded in the first place is reduced by tool search.